An entry like the following, found in a list on a workspace object, says that the workspace is the origin of the stored instructions:

```json
{
  "type": "slack_workspace",
  "slack_workspace_id": "slws_011CZkZnWa7xPc3uJfZe5LgT"
}
```

A channel that stores its own instructions shows the counterpart, `{"type": "slack_channel", "slack_channel_id": "slch_..."}`, also wrapped in a list. The field that records these origins for stored values is `sources`. It appears in responses from the Claude Tag API, a Claude Enterprise beta for changing and auditing how Claude is set up in Slack.